**Q: I'm curious whether real companies were using Claude Managed Agents with outside sandbox providers when self-hosted sandboxes launched. Any names?**

Anthropic named three customers in its May 19, 2026 announcement of self-hosted sandboxes, the customer-controlled environments where agents execute tools.

- Amplitude was building Design Agent, an internal tool for on-brand production UI and marketing design, on Managed Agents and Cloudflare for tighter observability and control.
- Clay's GTM engineering agent, Sculptor, built, tested and monitored workflows autonomously on Managed Agents and Daytona.
- Rogo, an AI platform for institutional finance, was building an analyst agent on Managed Agents and Vercel Sandbox to handle its proprietary data securely.